An unconfirmed write on the Claude Admin API's IP allowlist endpoints (beta) is one that ended in a timeout, a 503 or an automatic retry. An earlier attempt might have been saved, so wait a few seconds and read the list before trying again. In the Python SDK, the read is:

```python
client = anthropic.Anthropic()
allowlist = client.beta.organization.ip_allowlist.retrieve()
```

A refused request is different, because it saves nothing. Repeating a write that was saved changes nothing, provided nothing else changed the list.